**I'm scoping an integration and trying to estimate effort. How big is Zoom's Workforce Management API, roughly? A handful of calls or hundreds?**

It is small. The Workforce Management reference in the Zoom plugin (part of Anthropic's knowledge-work-plugins repository) counts 12 endpoint operations, spread across 9 path templates and grouped under 5 tags. A tag is the category under which the operations are listed. Organizational Groups is the largest tag, with 5 operations. Forecasts, Imports and Reports have 2 operations each, and Schedules has 1. There are more operations than path templates because some paths accept several HTTP methods: `/workforce-management/organizational-groups/{organizationalGroupId}`, for instance, supports GET, PATCH and DELETE.